Delay is what Anthropic now regards as the primary risk in patching, and manual approval steps add to it. The remedy may already be at hand, since by Anthropic's account most cloud and OS vendors ship patch automation that can often be switched on with a simple configuration change. Where an organization can accept the risk that an automated update causes an outage, Anthropic's post "Preparing your security program for AI-accelerated offense" recommends automating both patch deployment and reboots.